**Q: Brand-new eval, zero cases executed, process ended with status 2. I'd only just filled in `runner-scaffold.mjs` from the Claude API skill. Did I wire something up wrong?**

Probably not. The scaffold has a harness-integrity gate, a check that the eval harness matches a version you approved, and it makes the very first run exit with code 2. To clear it, run the script once yourself with `--approve-harness`. That run records a sha covering the runner file, any lockfile beside it or in the directory you run it from, and `_state.json.harness_paths`. The flag belongs to you as the human user. An AI agent that built the eval for you should leave the approval to you and not pass the flag itself.